Human resources at a manufacturer wants to have software sort through job applications. Kwame, the AI governance counsel, has to write up the impact of the plan, and his department expects the write-up to look like its earlier ones.

Anthropic's `ai-governance-legal` plugin, in the claude-for-legal repository, runs an AI impact assessment (AIA) in the team's house style with the command `/ai-governance-legal:aia-generation [use case]`. Kwame describes the use case in the argument:

```
/ai-governance-legal:aia-generation "AI-powered resume screening for HR"
```

The work moves through four steps in order. It begins with intake questions, then produces the impact assessment in the house format, then runs a policy consistency check, and ends with mitigation conditions. The assessment is a draft for attorney review, which Kwame verifies before deciding anything.